**Ending a subagent's wait at a usage limit in Claude Code**

In Claude Code's unattended retry mode, a subagent that reaches a usage limit can end up sleeping until that limit resets. Version 2.1.336, dated December 3, 2026, added a way for the mode to cut that wait short, though only at some usage limits. The variable that controls this is `CLAUDE_CODE_RETRY_WATCHDOG_MAX_SUBAGENT_MODEL_LIMIT_WAIT_MS`.